**Two costs, pick one: an idle process or a reachable URL**

A concert venue's developer is building an agent that drafts stage-setup checklists. Requests cluster around show days, with long quiet stretches between. He has to decide how his own server finds out that a job is waiting.

Self-hosted workers in Claude Managed Agents (beta) claim work in one of two ways. An always-on worker is a long-running process that polls the queue continuously. It stays up through quiet weeks, but it makes only outbound HTTPS requests, so nothing is exposed to Anthropic. A webhook-triggered worker wakes on the `session.status_run_started` event and then starts polling. The idle poller disappears, but a webhook endpoint that Anthropic can reach becomes mandatory.

If the venue can host such an endpoint, webhooks suit its bursts, using a Python, TypeScript or Go SDK worker. If not, always-on polling works with those SDKs and with the `ant` CLI.